Code Review, the pull request review feature of Claude Code, does not apply a `REVIEW.md` that is in or below a third-party code subdirectory. The names in this group are `vendor`, `third_party`, `third-party`, `thirdparty`, `node_modules`, `bower_components`, `external`, `extern`, `deps`, `godeps`, `pods`, `carthage`, `site-packages` and `contrib`. Every name is compared with the whole subdirectory name, at any depth, without regard to case.